The Linked platforms page in the Claude Console is where customers manage every link they have made under linked billing, the beta feature that connects their organization to a platform's app and has Anthropic bill them directly. On this page a customer can set a monthly spend limit for a platform and unlink at any time. The organization's Admin and Billing members usually get an email confirming a link after approval, and another if they unlink.